The first request from a pet-sitting marketplace's new assistant is rejected with a validation error. Its developer supplied the address and name of the remote server that holds the sitter-availability tools, left `tools` out, and expected Claude to pick the tools up from the connection.

The MCP connector, the Claude API beta that lets Claude call tools on a remote MCP server, takes two parameters together. `mcp_servers` defines the connection. `tools` must also include an `mcp_toolset` entry that references the server by name, and omitting that entry is rejected as a validation error. The corrected Python call:

```python
client.beta.messages.create(
    model="claude-opus-5-6", max_tokens=1024,
    betas=["mcp-client-2025-11-20"],
    mcp_servers=[{"type": "url", "url": "https://example/sse", "name": "sitters"}],
    tools=[{"type": "mcp_toolset", "mcp_server_name": "sitters"}],
    messages=[{"role": "user", "content": "Who can watch two cats on Saturday?"}],
)
```

Any server added to `mcp_servers` later needs exactly one toolset entry of its own.